Ingrid, a contractor, has her own style preferences saved on her laptop, while her client's company and the repository she works in each supply instructions as well. She wants to know in what sequence the assistant sees all these layers.

Claude Code loads CLAUDE.md instruction files from the broadest scope to the most specific:

1. Managed policy, the organization-wide file run by IT or DevOps
2. User instructions, such as `~/.claude/CLAUDE.md`
3. Project instructions, in `./CLAUDE.md` or `./.claude/CLAUDE.md`
4. Local instructions, in `./CLAUDE.local.md`

A project instruction therefore appears in context after a user instruction. For Ingrid, the company policy comes first, then her personal preferences, then the repository's shared standards, and finally any private notes she keeps for that one project. Claude treats these files as context rather than enforced configuration.